Users who open a cookbook notebook can see what results to expect from it, because the notebook's outputs are stored along with it. Showing those expected results is the stated reason that outputs stay in place. The practice is intentional and is noted in the quality standards part of the contributing guide for the Claude Cookbooks, Anthropic's repository of code and guides for building with Claude.